A startup's technical cofounder is deciding how much of the team's programming to hand to AI: help while typing, or whole tasks done by an agent. The Powered by Claude directory, claude.com's list of businesses that use Claude, includes both kinds under Coding tools. For assistance while writing, Cursor is an AI-powered code editor built by Anysphere that provides code completion, generation and editing. Augment Code provides AI-powered coding assistance and development tools with intelligent suggestions and automation. For delegated work, Devin is described as an autonomous AI software engineer that can write, run and test code, aimed at helping teams clear their backlogs. Factory is building AI-powered software development agents that automate coding tasks.